**Glossary: thread terms in Claude Managed Agents**

These terms apply to multiagent sessions in Claude Managed Agents, a beta feature of the Claude API whose endpoints need the header `anthropic-beta: managed-agents-2026-04-01`.

**Session thread.** The event stream of one subagent inside a multiagent session. A developer who wants to see what a particular subagent is doing reads its thread. All thread paths start with `/v1/sessions/{session_id}/threads`.

**ListThreads.** `GET /v1/sessions/{session_id}/threads`. It enumerates the threads of a session, and the result is paginated.

**GetThread.** `GET /v1/sessions/{session_id}/threads/{thread_id}`. It returns one thread. The returned object has `status`, `parent_thread_id`, `stats` and `usage` fields, and an `agent` field.

**Agent snapshot.** The content of a thread's `agent` field, as returned by GetThread. It is a snapshot of the agent, delivered with the thread.

**ListThreadEvents.** `GET /v1/sessions/{session_id}/threads/{thread_id}/events`. It returns the events that have already happened on one thread. Like ListThreads, it delivers results page by page, so one response may not hold the whole history.

**StreamThreadEvents.** `GET /v1/sessions/{session_id}/threads/{thread_id}/stream`. It sends one thread's events over SSE (server-sent events).

**ArchiveThread.** `POST /v1/sessions/{session_id}/threads/{thread_id}/archive`. It archives a thread. Of the five thread operations, this is the single one that uses `POST`; ListThreads, GetThread, ListThreadEvents and StreamThreadEvents all use `GET`.

In the Python and TypeScript SDKs, the methods are `list`, `retrieve` and `archive` on `client.beta.sessions.threads`, and `list` and `stream` on `client.beta.sessions.threads.events`.